A graduate student in a cell biology lab has finished an experiment and holds a list of genes. She wants to find out which known groups of genes her list overlaps with more than expected, and she would like to work on that question with Claude. The analysis she has in mind is called gene set enrichment analysis, and the Claude marketplace has a plugin for it: Enrichr MCP Server, made by Tianqi Tang.

The plugin is a Model Context Protocol (MCP) server. It provides gene set enrichment analysis by using the Enrichr API, and it has multi-library support, so it is not tied to a single Enrichr gene set library. Its marketplace page sums it up as "Gene set enrichment analysis using Enrichr API with multi-library support" and carries an "Add to Claude" button.